Having finished text support for an appliance maker's Android app, Fatima moves on to face-to-face calls so that customers can show an agent a broken dishwasher. She wonders whether to repeat the sign-in step from her earlier work.

In the Android Contact Center examples of the partner-built Zoom plugin (anthropics/knowledge-work-plugins), the video pattern has no `login()` call, although the chat pattern does. It gets the video service, initializes it with type `ZoomCCIInterfaceType.VIDEO`, sets the video options, adds a `ZoomCCVideoListener` and calls `fetchUI()`:

```kotlin
val service = ZoomCCInterface.getZoomCCVideoService()
service.init(
    ZoomCCItem(
        entryId = videoEntryId,
        sdkType = ZoomCCIInterfaceType.VIDEO,
        serverType = CCServerType.CCServerWWW
    )
)
service.setVideoPreviewOption(VideoPreviewOption.ZmCCVideoPreviewOptionDefault)
service.setAutoJoinWhenVideoCreated(false)
service.setUseBackwardFacingCameraByDefault(false)
service.addListener(object : ZoomCCVideoListener {})
service.fetchUI()
```

The listener in this example overrides nothing. Following it, Fatima goes straight from `addListener` to `fetchUI()`.